Managing contacts and mailing lists, sending transactional emails and working with events can all be done from within Claude, according to one listing in the Claude marketplace. Those three tasks are not the stated limit, since the same listing adds access to everything else available through the Loops API. The plugin that makes these claims is Loops, listed at claude.com/marketplace/plugins/loops.